Allowed, held for your approval, or checked by the server: those are the three ways a tool call from a Claude Managed Agents agent can be handled. The choice applies to built-in tools such as bash, to MCP tools, and to custom tools that you define yourself. The settings that make this choice for each call are permission policies.